Oleksandr has seen Claude Code plugins that come from `claude-plugins-official`, Anthropic's official marketplace, and wants his testing plugin to appear there too. He opens claude.ai/directory/manage expecting that submitting there will get it listed in the official marketplace.

It won't. Anthropic's official marketplace doesn't take submissions through the directory portal. That developer portal submits to Anthropic's directory, a separate catalog that users browse on claude.ai and in Cowork to add plugins and connectors, and whose listings also reach Claude Code users.

Oleksandr can still use the portal to get a directory listing, or he can publish through his own marketplace by adding a `.claude-plugin/marketplace.json` file that lists the plugin to a git repository, which needs no submission form.